# Upgrade notes: `"file_unchanged"` and TypeScript Agent SDK v0.3.317

`FileReadOutput` is the TypeScript Agent SDK type for results of the `Read` tool. It is a union discriminated on `type`, with five variants: `"text"` for content with line counts, `"image"` for base64 JPEG, PNG, GIF or WebP data, `"notebook"` for cells, `"pdf"` for a base64 document, and `"parts"` for a `count` and an `outputDir`.

Agent SDK v0.3.317 removed `"file_unchanged"` from that union. Code that checks for the value stops compiling once you upgrade. The right fix depends on which Claude Code version produced the Read results your code handles.

**Every result comes from Claude Code v2.1.317 or later.** Delete the check.

**Some results come from an earlier version.** Saved results count here, even when your live sessions run a newer version. Keep the check, declare the removed type yourself, and cast the Read call's `tool_use_result` to a union that includes it:

```typescript
import type { SDKUserMessage } from "@anthropic-ai/claude-agent-sdk";
import type { FileReadOutput } from "@anthropic-ai/claude-agent-sdk/sdk-tools";

type FileUnchanged = {
  type: "file_unchanged";
  file: { filePath: string };
  source?: "seeded";
};

function readResult(message: SDKUserMessage) {
  return message.tool_use_result as FileReadOutput | FileUnchanged;
}
```

Call `readResult` with the user message that carries the Read result, then inspect the `type` of the value it returns. Note that the two imports have different paths: `SDKUserMessage` comes from the main package, `@anthropic-ai/claude-agent-sdk`, and `FileReadOutput` comes from the `sdk-tools` subpath, `@anthropic-ai/claude-agent-sdk/sdk-tools`.